Highlights in a lecture-video search tool creep toward the top-left of each slide. The developer sends 1920x1080 frames to a standard-resolution-tier Claude model and divides the returned pixels by 1920 and 1080.

The divisor is wrong. On that tier the Claude API resizes the frame to 1456x819, and Claude's coordinates are pixels in that smaller image. Normalizing, which turns pixels into fractions from 0 to 1, must divide by the resized dimensions. A point at (728, 409.5) is then (0.5, 0.5), the frame's center. This Python code computes the resized size and divides by it; pass 1568 and 1568 for standard-tier models, or 2576 and 4784 for high-resolution-tier ones.

```python
import math

def resized_size(width, height, max_edge=1568, max_tokens=1568):
    def fits(w, h):
        return (
            math.ceil(w / 28) * 28 <= max_edge
            and math.ceil(h / 28) * 28 <= max_edge
            and math.ceil(w / 28) * math.ceil(h / 28) <= max_tokens
        )

    if fits(width, height):
        return (width, height)
    if height > width:
        resized_h, resized_w = resized_size(height, width, max_edge, max_tokens)
        return (resized_w, resized_h)
    aspect_ratio = width / height
    lo, hi = 1, width
    while lo + 1 < hi:
        mid = (lo + hi) // 2
        if fits(mid, max(round(mid / aspect_ratio), 1)):
            lo = mid
        else:
            hi = mid
    return (lo, max(round(lo / aspect_ratio), 1))

def to_relative_coordinates(x, y, original_width, original_height,
                            max_edge, max_tokens):
    resized_w, resized_h = resized_size(original_width, original_height, max_edge, max_tokens)
    return (x / resized_w, y / resized_h)
```